A team that wraps its Compliance API calls in a general-purpose HTTP retry library, configured to resend on any 5xx status, has one rule to add by hand. Certain 500 responses are deterministic, so resending them only reproduces the error. The library needs logic that reads the `x-should-retry` response header and skips the retry when its value is `false`. Clients that go through the Anthropic SDK get this behavior already, because the SDK respects the header on its own.